**How to bring memory from another AI service into Claude (new memory experience)**

These steps use Claude's built-in import flow on the web or Claude Desktop. Imports work on Free, Pro, Max, Ultra, Team, and Enterprise plans, except for Enterprise organizations on the legacy memory experience, where they aren't currently available.

1. **Get your memory out of the old service.** Send it Anthropic's recommended prompt, which Claude's import flow displays. The prompt asks the service to list every memory it has stored about you, plus any context learned from past conversations, in a single code block. Each entry takes the form `[date saved, if available] - memory content`, with your words kept verbatim where possible and nothing summarized, grouped, or omitted. The service is then asked to confirm whether the set is complete or more entries remain.
2. **Open the import flow.** In Claude, go to Settings > Your Claude and select "Import." In the older Settings layout, the starting point is Settings > Memory. You'll see the prompt along with a text box for the results.
3. **Paste and submit.** Put the exported text in the box and click "Add to memory." Claude extracts the key information and stores it as individual memory entries, which you can review in the memory panel. Your updated memory shows up shortly after the import completes.
4. **Check the result.** Click "See what Claude learned about you." A new conversation starts with the prompt "I updated my memory. What did you learn about me?"

Memory imports are experimental and still in active development, so Claude may not always successfully incorporate what you import.